The 400 `invalid_request_error` for web tool domain lists in Claude Managed Agents signals that an `allowed_domains` or `blocked_domains` list on `web_search` or `web_fetch` breaks the list rules. It is raised when an agent is created or updated, and when a session is created or updated by a request that supplies `tools`. Its message identifies the faulty entry by the list's name and a position counted from zero, so `allowed_domains.0: IP addresses are not supported...` refers to the first item of the allow-list.